# Worked example: three failures while rolling out a Claude apps gateway

A platform engineer deploys the Claude apps gateway as a container against a shared PostgreSQL database.

On the first deploy the container exits with `requires the native binary`. The image runs the gateway under Node, which the gateway refuses. She rebuilds the image, installing Claude Code with one of the standalone install methods.

The second deploy reaches the database and exits with a Postgres permission error. The role that the gateway connects as has no DDL rights (rights to define database objects) on its schema, so she grants it `CREATE` on the gateway's schema. Had the error been `must be owner of table`, the grant alone would not have been the whole fix, and she would also have made the role the owner of the gateway's tables.

The gateway now boots, and she adds replicas. A new replica's boot log shows `remaining connection slots are reserved`, while replicas already running emit `postgres connection closed` warnings. PostgreSQL can also report this condition as `sorry, too many clients already`. Both messages mean that the replicas' combined demand exceeds the connections the database has left for the gateway, so PostgreSQL refuses the extra ones. She sizes the connection pool so that the total across all replicas fits what the database has available.